**Which step asks for approval in the channel relay test**

Asking Claude to list the files in a directory through a Claude Code channel doesn't itself produce a prompt, since that action is read-only. Approval becomes necessary at the next step, when Claude sends its answer back with the channel's `reply` tool while the session is in manual mode. The dialog opens in the local terminal, and shortly afterward the `/events` stream of the sample server `webhook.ts` shows a five-letter ID alongside the tool name `mcp__webhook__reply`. A channel is an MCP event server, offered as a research preview that Team and Enterprise organizations explicitly enable.